**Q: Can I key my inventory database on plugin name? We pull everything from the Claude Enterprise Plugins API.**

Name alone is not a safe key. Plugins live in containers called marketplaces, and a plugin's name is unique only within its own marketplace, so two marketplaces could each hold a plugin of the same name. Use the plugin's `id`, or combine `marketplace_id` with `name`. It also helps to store ownership. A marketplace is owned either by the organization or, in the case of a personal marketplace, by one member. The plugin's `owner.type` tells you which kind holds it: `organization` for an organization marketplace and `user` for a member's personal marketplace.